**Omitting `"thinking"` on Claude Opus 5**

The `"thinking"` field is optional on Claude Opus 5, and thinking is on by default there. A Claude Messages API request that leaves the field out runs adaptive thinking, exactly as if it had sent `{"type": "adaptive"}`. This is a change from Opus 4.8 and Opus 4.7: on those two models, omitting `"thinking"` means that no thinking takes place.